`/legal-builder-hub:registry-browser [query]` searches the watched registries for community skills, and `/legal-builder-hub:skill-installer [skill]` installs one. Both commands belong to the Legal Builder Hub plugin in Anthropic's `claude-for-legal` repository. The installer works through a sequence: it gates the skill against the admin-controlled allowlist, fetches it, shows the raw `SKILL.md`, performs a trust check, runs QA, and then installs it.